Three years from the date the Federal Financial Report (FFR) is submitted is how long NIH grantees must keep their study records. The clock starts at FFR submission. This figure appears under heading 10.1.9.2, "Study Records Retention," in the protocol template for NIH-funded Phase 2 and 3 trials that Anthropic ships with its clinical-trial-protocol skill, a file named `FDA-Clinical-Protocol-Template.md` in the anthropics/healthcare GitHub repository.